**Claude Design: what changed on June 17, 2026**

Claude Design, Anthropic's design feature in Claude, gained three capabilities in its beta update of June 17, 2026. First, it keeps to a user's design system across projects, so the user's components carry from project to project. Second, it lets users make edits directly on the canvas. Third, it connects to more of the tools that its users already use.